The `anthropic` key under `networkPolicy.egress` in the Claude Enterprise MCP tunnel Helm chart is where a new install that uses the chart's egress policy allows the network's forward proxy, by port and IP ranges:

```yaml
networkPolicy:
  egress:
    enabled: true
    anthropic: {port: 3128, cidrs: [10.20.0.15/32]}
```

Don't edit it yet on a running stack, because a changed value can cut the old pods' connections. Put the forward proxy's `cidr` and `port` under `mcpServers` instead, and change `anthropic` in a second egress policy change.